**Cowork and Code tab sessions under a provider restriction**

Cowork and Code tab sessions in Claude Desktop are subject to the same provider list that an administrator sets for Claude Code. An organization restricting Claude Code to its Claude apps gateway should check those desktop sessions before rollout, looking at whether Claude Desktop signs in through the gateway or to claude.ai, because each case can call for an extra list value. The list in question is the `allowedProviders` key in `managed-settings.json`, whose `["gateway"]` setting needs Claude Code v2.1.285 or later.